# Review comments on a proposal to run Claude Code in virtual machines

> **Proposal:** "A VM and a container isolate Claude Code to the same degree."

They differ. Among the isolation options for Claude Code, a dedicated virtual machine separates most strongly. It isolates a full operating system with a kernel of its own, and cloud or microVM deployments add their own virtualized hardware.

> **Proposal:** "Everyone should use a VM by default."

State the reason first, since setup effort for a VM is high. The approach is meant for two cases: a security policy that calls for kernel-level separation between the agent and the host, and compliance requirements that no host-level approach satisfies.

> **Proposal:** "A VM means renting cloud instances."

Cloud instances are one option. Local hypervisors work too, as do microVMs such as Firecracker. Docker Sandboxes is also worth listing: it is a standalone product from Docker, able to run Claude Code in a microVM that has its own Docker daemon.

> **Proposal:** "Claude Code will refuse to start outside our VM image."

It will not, because Claude Code does not enforce VMs or custom containers. Put Claude Code in the approved image and distribute it that way. Then have device management or software allowlisting tools stop installation outside the image.

> **Proposal:** "Inside the VM, nothing leaves."

Please remove this line. A session with network access can leak data Claude can read, and prompts and the files Claude reads are sent to the Anthropic API or the configured provider regardless of the sandbox.